A coding helper kicks off a test suite in the background. Sometimes it prints "the tests are running" and quits without a report, because its loop exits whenever the stop reason is `end_turn`.

Async tools on the Claude Messages API allow two ways of waiting. Anthropic's async tool loop tutorial uses `claude-opus-5-6`, and in a typical run the model calls the slow `run_tests` tool and then either calls the `wait` tool or ends its turn. It might first say that the tests are running.

The loop has to cover both paths. When `wait` is the only tool called while work runs, the tutorial holds that call unanswered until a running call finishes or the time limit passes. When the turn ends while a call runs, it waits up to 30 minutes for a call to finish, sends the late result (the output delivered after the first, running result), and continues.